**Starting too many agents in one run**

A workflow, the multi-agent program written by an agent in the Claude Managed Agents beta, can start only so many agents. Going over one of the server's other limits on workflows ends a run with `unknown_error`, which is also the type used when the server cannot continue the run. Exceeding the limit on started agents, by contrast, has an error type of its own in the run's `result`: `thread_limit_error`.